**Questions and answers on the Tenex and Anthropic security workshop**

*What is the workshop called, and who runs it?*
Its full title is "Claude for Security Leaders: Cyber 101 Virtual Workshop with Tenex". It comes from Anthropic together with Tenex, a partner of Anthropic.

*How long is it, and how is it offered?*
The live session runs 90 minutes, and it is listed as available on demand. It deals with what changed in security over the year and what to do about those changes.

*Is it only for leaders?*
No. Despite the title, the intended audience is both security leaders and practitioners who are new to using Claude for security work. That includes people in governance, risk and compliance, in vulnerability management, and in identity and access management. It also includes those in cloud and infrastructure security, application and product security, and security operations and incident response.

*What does it say about where a team should begin?*
The starting point it explains is a single important app that the team can fix fast. Alongside the reasons for that choice, the session covers the questions that determine which security finding gets handled first.

*What do attendees have when it ends?*
They take home the triage skill and prompts from the session, ready to use with their own team. Triage, in this workshop, is the work of sorting findings, ranking what matters and deciding who fixes what. Attendees also leave with a clear first step.